**Board briefing: questions about adopting Claude at a nonprofit (Team and Enterprise plans)**

*What will we have in hand once the groundwork is done?*
Claude Academy's tutorial on nonprofit data handling and AI use policy produces three things. The first is a written answer to "how is my data used by Claude?", with links to public pages that the executive director, the board or legal counsel can verify independently. The second is a one-page AI use policy carrying leadership's signature. The third is an invitation for all staff to the organization's Claude account, which brings AI use off personal accounts and onto one the admin governs.

*Can Claude look through all of our systems?*
No. Claude receives what staff type or paste and the files they upload, such as PDFs, spreadsheets and documents. Connectors, if turned on, let it read from tools like Microsoft 365 or Google Drive. It can't reach a tool that hasn't been connected, and from a connected one it retrieves only what's relevant to what someone asks.

*Would Enterprise give us better default data handling than Team?*
The defaults match. Neither plan trains on the organization's data by default (thumbs-up or thumbs-down feedback, which Owners can turn off, is the exception). Default privacy is the same, and both plans carry SOC 2, ISO 27001 and ISO 42001 certifications.

*Can we treat these answers as legal advice?*
No. Claude Academy's answers summarize Anthropic's public documentation in plain English. The organization's own agreement with Anthropic prevails wherever the two differ. For most Team plans, that means the Commercial Terms accepted when the account was created.